**`partial_json`: chunks of tool input**

`partial_json` is the field of an `input_json_delta` delta that holds one piece of a streamed tool call's input in the Claude Agent SDK (partial messages enabled). Record the tool name and empty a string buffer on the `tool_use` `content_block_start`, append each chunk, then use the buffer and clear the tool on `content_block_stop`. A cut stream can leave the input incomplete. In Python, for each `StreamEvent`, with `current_tool = None` and `tool_input = ""` set before the loop:

```python
event = message.event
event_type = event.get("type")

if event_type == "content_block_start":
    content_block = event.get("content_block", {})
    if content_block.get("type") == "tool_use":
        current_tool = content_block.get("name")
        tool_input = ""
elif event_type == "content_block_delta":
    delta = event.get("delta", {})
    if delta.get("type") == "input_json_delta":
        tool_input += delta.get("partial_json", "")
elif event_type == "content_block_stop":
    if current_tool:
        print(f"Tool {current_tool} called with: {tool_input}")
        current_tool = None
```